The tool behind a car-parts retailer's Java assistant returns fitment tables as one long piece of text, wrapped with `BetaToolResultBlockParam.Content.ofString()`. Its maintainer wants the tables cached for follow-up requests and sees no place to say so.

In the Claude Java SDK's tool runner, the beta helper that runs tools and sends results back, the fix is a different factory method. Swap `ofString()` for `ofBlocks()`, then set `cacheControl` on the inner text block to enable prompt caching:

```java
return BetaToolResultBlockParam.Content.ofBlocks(List.of(
    BetaToolResultBlockParam.Content.Block.ofText(
        BetaTextBlockParam.builder()
            .text(fitmentTable)
            .cacheControl(BetaCacheControlEphemeral.builder().build())
            .build())));
```

One limit explains why the setting belongs there: the Java runner does not currently support `cache_control` on the outer `tool_result` block that surrounds the content.